New Claude API functionality that you can try and give early feedback on is offered as beta features. In the Anthropic Python SDK, most of these (not all) are reached through `client.beta`. Each feature also has to be enabled: find its beta header and list it in the `betas` field of the message that you create. The resulting call has this shape, with `...` standing for the usual message parameters and for the header values:

```python
client.beta.messages.create(..., betas=[...])
```

As an example of a header, context editing is enabled with `context-management-2025-06-27`.